**Identity-provider-synced groups for looser policy**

A group synced from the identity provider through SCIM is the right kind to pick when a Claude Code group configuration loosens policy. With a synced group, no one can add themselves to it in the admin console and so gain the more permissive settings. The alternative kind is a custom group managed in the admin console. Group configurations are part of Claude Code server-managed settings on Enterprise plans and aren't available yet for organizations with HIPAA enabled.